**Line numbers in a memory file response**

*Total beginner question, sorry. Claude asked my app to `view` a memory file. Do I paste the raw text back, or does it get dressed up somehow?*

In the documented example for the Claude API memory tool, which works with Claude 4 and later models, the text is formatted. The `tool_result` content starts with a sentence naming the file, and then every line of the file follows, prefixed by its line number and a tab:

```json
{
  "type": "tool_result",
  "tool_use_id": "toolu_01D5E6F7G8H9I0J1K2L3M4N5",
  "content": "Here's the content of /memories/customer_service_guidelines.xml with line numbers:\n     1\t<guidelines>\n     2\t<addressing_customers>\n     3\t- Always address customers by their first name\n     4\t- Use empathetic language\n..."
}
```

Your application builds this string, because the memory tool is client-side.